**Q: Can I keep the Agent Approval Check settings in a separate file rather than in the workflow? Any catch?**

You can. Agent Approval Check, the anthropics/claude-code-action action that requires human approvals on agent-authored PRs, has a `config_file` input, empty by default. It takes the path to an agent-identities YAML file that replaces the inline inputs.

The catch is where the file is read from. If you set `config_file`, your workflow must check out the base branch to read it, which is the default behaviour of `actions/checkout` under `pull_request_target`. Never check out the PR head ref. Doing so would let the PR author control the config and bypass the check.